Before a paid Claude subscriber's purchased credits expire, an email from Anthropic arrives as advance notice. There is no need to wait for it, because the dates can be checked directly: open Settings and go to the Usage page, where expiration dates for usage credits are shown. Checking is worthwhile on Pro, Max, and Ultra accounts since unused credits are removed from the balance when they expire.